Unwrap is a plugin listed in the Claude marketplace at claude.com/marketplace/plugins/unwrap. Its listing sums up the plugin in one line: "Search and analyze customer feedback". The page carries an "Add to Claude" link, which is how the plugin can be added to Claude, followed by a short description of what Unwrap does and the names of its tools.